Field technicians ask a repair assistant about a long equipment manual, and second questions feel as slow as first ones. The Python developer behind it wants a two-request test showing whether anything changes between turns.

Cache diagnostics on the Claude API compares consecutive requests and reports where they diverged. In the Python SDK, the `diagnostics` argument goes on `client.beta.messages.create`:

```python
client = anthropic.Anthropic()
SYSTEM = "You answer repair questions. <document>...</document>"

r1 = client.beta.messages.create(
    model="claude-opus-5-6",
    max_tokens=1024,
    cache_control={"type": "ephemeral"},
    system=SYSTEM,
    messages=[{"role": "user", "content": "How do I reset the pump?"}],
    diagnostics={"previous_message_id": None},
)

r2 = client.beta.messages.create(
    model="claude-opus-5-6",
    max_tokens=1024,
    cache_control={"type": "ephemeral"},
    system=SYSTEM,
    messages=[
        {"role": "user", "content": "How do I reset the pump?"},
        {"role": "assistant", "content": r1.content},
        {"role": "user", "content": "What if it still leaks?"},
    ],
    diagnostics={"previous_message_id": r1.id},
)
```

Turn 1 opts in with `None`, since nothing precedes it. Turn 2 extends the history with `r1.content` as the assistant turn and points back to `r1.id`. The result is in `r2.diagnostics`.